An operations dashboard for a documentation-site builder saved the ID of each agent session but nothing about the repository attached to it. Now a maintainer needs a handle on that repository in order to change its token. In Claude Managed Agents, a mounted GitHub repository is a session resource with an ID of its own, and the Go SDK's beta namespace lists a session's resources:

```go
listed, err := client.Beta.Sessions.Resources.List(ctx, session.ID, anthropic.BetaSessionResourceListParams{})
if err != nil {
    panic(err)
}
repoResourceID := listed.Data[0].ID
```

`client.Beta.Sessions.Resources.List` receives the context, the session ID and an `anthropic.BetaSessionResourceListParams` struct, left empty here. The resources come back in the result's `Data`, and each has an `ID`; `listed.Data[0].ID` reads the first one. That value is what `client.Beta.Sessions.Resources.Update` takes as its positional argument.